**What the MCP Skills extension does**

The Skills extension for the Model Context Protocol (MCP), `io.modelcontextprotocol/skills`, allows an MCP server to expose workflow instructions and supporting files to its clients. A client can do three things with it: discover which skills are available, retrieve their metadata, and read their contents. Reading uses the Resources primitive that MCP already has. Support in SDKs and host applications is still being implemented.